A test engineer at a moving company is writing fake streams for a quote assistant and wants one fixture for every way a half-sent function call can finish. So far she has covered only running out of tokens.

The assistant runs `claude-opus-5-6` on the Claude API with strict tool use, meaning `strict: true` on each tool so that inputs follow its JSON Schema. When a streamed strict call ends unfinished, the stream closes in one of three ways:

- `stop_reason: "schema_enforcement_failed"`
- an early stop, with `max_tokens` as one example
- an `error` event

Each fixture should leave the last `tool_use` block open, with truncated input, no `content_block_stop` event and no block after it. In all three, the test should confirm that no tool call runs and that the open block is not sent back in the next request.